**Q: A colleague says lowering effort on the Claude API is basically free savings. Does that hold for an agent doing long refactoring jobs?**

For long-horizon coding it is not free. Nearly flat curves showed up in research and knowledge work, but coding over many steps behaved differently in Anthropic's published runs. Each step down in effort (the `output_config.effort` setting, on models that expose it) lost a few points of pass rate, in the single digits, and cut cost per task substantially. At the top end, the highest settings added little while costing a large multiple.

You are therefore choosing a point on a real cost-versus-quality curve. The published results are directional and vary by model, so test each accepted level on your own refactoring tasks and decide how much pass rate a given saving is worth.